**Q: I wanted to fix a typo in a Claude Tag credential's name, but I don't have the secret handy. I assume every update makes me send the whole credential again, secret included?**

A rename doesn't need the secret. With Update Bundle Credential, a beta Claude API endpoint, you can send `display_name` alone:

```json
{"display_name": "Internal billing API"}
```

Fields that you leave out, such as `allowed_hosts`, `auth` and `path_prefixes`, stay unchanged. The secret must be included in only two cases: when the update lets the credential match requests that it did not match before, or when it changes a setting in `auth`, the object that describes how the credential authenticates. A name change does neither. The exception is a credential whose `read_only` is true, which is changed in claude.ai.